**Q: I'm writing my first Claude Code subagent and copied `disallowed-tools` from one of my skills. Is that valid? What can go in the header?**

The subagent field is spelled `disallowedTools`. The hyphenated `disallowed-tools` belongs to skills. A subagent definition in `agents/*.md` accepts these YAML frontmatter fields: `name`, `description`, `tools`, `disallowedTools`, `model`, `permissionMode`, `maxTurns`, `autoCompactWindow`, `skills`, `mcpServers`, `hooks`, `memory`, `background`, `effort`, `isolation`, `color`, `initialPrompt`, `omitClaudeMd`, and `experimental`.

There is one caveat if you plan to distribute the agent. Agents shipped in a plugin honor only a subset of these fields, so don't assume that every field in the list takes effect there.